**How long an incognito chat lasts**

Thirty days without use is the default limit for an incognito chat (one kept out of history and search) while Claude Desktop on third-party platforms (3P) keeps running. Other events end it regardless: quitting or restarting the app deletes it from the device, signing out does too, and following a crash the deletion takes place at the next app start. None of these deletions can be undone. Incognito chats need version 20.10192.0 or later, and an administrator replaces the 30-day figure by setting `chatSessionRetentionDays`.